**What values do I need to handle for `evaluated_permission` in Claude Managed Agents, and is `evaluation` always there too?**

There are three values: `allow`, `ask` and `deny`. The field appears on `agent.tool_use`, the event for a built-in tool of `agent_toolset_20260401`, and in the same way on `agent.mcp_tool_use`, the event for an MCP tool. One piece of code can therefore handle both event types.

The `evaluation` field usually accompanies it on those two events, but "usually" is the guarantee you get. Model it as optional in your types and make sure your parser tolerates an event without it. When a tool call pauses for approval, your client approves or denies it by sending a `user.tool_confirmation` event.